**Built-in tab of `/plugin`: bundled skills**

The Built-in tab of Claude Code's `/plugin` command started listing bundled skills in version 2.1.359, dated January 5, 2027. Bundled skills are the ones that come with Claude Code, and the release named `/code-review`, `/loop` and `/batch` as examples. From that tab, a user could turn off any bundled skill they didn't want.